**Which limits should I look up for my throttling code? I use OpenAI's SDK, but the requests go to Anthropic.**

Look up Anthropic's standard rate limits for the `/v1/messages` endpoint. Those are the limits that calls through Claude's OpenAI SDK compatibility layer follow, even though your code sends Chat Completions requests to `/v1/chat/completions`.

If the throttling code reads response headers, a few names differ from OpenAI's. `x-ratelimit-remaining-requests`, `x-ratelimit-remaining-tokens` and `retry-after` are fully supported. `x-ratelimit-limit-requests` and `x-ratelimit-limit-tokens` are not returned; the request limit arrives in `x-ratelimit-requests` and the token limit in `x-ratelimit-tokens`.